**Q: I'm moving a Claude integration from Google's `:rawPredict` endpoint to Microsoft Foundry. I assume the API version stays in the JSON payload. Is that right?**

No, it moves to an HTTP header. In Anthropic's example of the Claude Messages API on Microsoft Foundry, the version is sent as `anthropic-version: 2026-10-21`, right beside the content type:

```bash
-H 'Content-Type: application/json' \
-H 'anthropic-version: 2026-10-21' \
```

The `anthropic-version` header states which version of the Claude API you want to use. It is spelled with a hyphen. The body field that you remember, `"anthropic_version"` with an underscore, is how the Google Cloud (Google managed) example carries the version. The Foundry example's JSON body has no such field.